**Looking into Commerce Layer returns and carts from Claude**

An organization that wants data from its Commerce Layer return history can use `returns-search`, `returns-stats`, `returns-breakdown` or `returns-date-breakdown`. For cart history, the matching options are `carts-search`, `carts-stats`, `carts-breakdown` and `carts-date-breakdown`. Both groups use a plural resource name as the prefix, followed by the same four suffixes. All eight are exposed by the Commerce Layer Metrics MCP server, the plugin listed in the Claude marketplace as Commerce Layer Metrics.